An engineer has inherited a Claude Security scan project with no handover notes. The scans seem to cover a different branch than before, and the threat model reads like an older draft.

She can rebuild the history from the Compliance API activity feed, `GET /v1/compliance/activities`, by passing these types in `activity_types[]`. For repositories, `claude_security_scan_project_asset_added` and `claude_security_scan_project_asset_removed` show one joining or leaving the project, and `claude_security_scan_project_asset_updated` shows its scan settings, such as branch or directories, being changed. `claude_security_scan_project_ownership_transferred` marks ownership passing to a member of the organization.

The threat model is one of the project's knowledge documents. These are tracked by `claude_security_knowledge_document_created`, `claude_security_knowledge_document_deleted`, `claude_security_knowledge_document_updated` and `claude_security_knowledge_document_version_restored`. The last type would explain the older draft: it means that an earlier version was written back as the document's newest version.